Suppose a Claude Code GitHub Actions workflow uses Amazon Bedrock, Google Cloud's Agent Platform, or Microsoft Foundry, and the failure is not an authentication error but concerns how the workflow is triggered or how CI behaves. Treat it as you would in a setup that calls the Claude API, using the standard Claude Code GitHub Actions troubleshooting guidance and the `anthropics/claude-code-action` FAQ. Failures of this kind are trigger and CI problems, and they act alike in both setups.